Choices like theme, editor mode and verbose output were written to the file `~/.claude/settings.json` starting with Claude Code 2.1.119, released April 23, 2026. They also joined the override precedence among project, local and policy settings, which meant a stored choice could be overridden at those levels. The command whose settings received this treatment was `/config`.